Believing that a client holds only one such function, the developer of a car rental damage-report summarizer merged request logging and request timing into a single long routine around his Claude calls. He would prefer two short ones.

He can split them. An Anthropic SDK client accepts several middleware (functions that run around each send), and all of them are passed when the client is created. With two called `first` and `second`:

- Python: `middleware=[first, second]`
- TypeScript and Ruby: `middleware: [first, second]`
- C#: `Handlers = [first, second]`
- Go: `option.WithMiddleware(first, second)`
- Java: `.addInterceptor(first).addInterceptor(second)`
- PHP: `'middleware' => [$first, $second]`
- Rust: `.middleware(first).middleware(second)`

They run in registration order, with `first` wrapping `second`: the "before" code of `first` runs first, and its "after" code runs last.